When a Zoom OAuth token has been explicitly revoked, the way forward is for the user to re-authorize the app. That guidance appears in the error table of the OAuth token lifecycle guide that ships with the Zoom plugin, a partner-built Claude plugin in Anthropic's knowledge-work-plugins repository. The table assigns this case its own code, separate from 4733 for authorization codes and 4735 for refresh tokens: error 4741, "Token has been revoked".